`anthropic_beta` is the request body array that turns on per-message effort on Amazon Bedrock (`bedrock-runtime`), the InvokeModel API. Per-message effort is the beta feature that changes a Claude conversation's effort level through a `system` message with `output_config.effort`. On this API, the value `mid-conversation-output-config-2026-07-01` is sent in that array instead of as a header. The relevant part of the JSON body is:

```json
{
  "anthropic_beta": ["mid-conversation-output-config-2026-07-01"]
}
```